Describing what happened is how a salesperson working in Claude can get a call logged and the HubSpot records updated. Spotting stalling deals is a second task available in the same place, done by reviewing the sales pipeline. These two abilities, call logging and pipeline overview, belong to the HubSpot Sales plugin, which runs HubSpot sales workflows directly from Claude.